Giving Claude Opus 5.6 a budget of 64,000 tokens for a task takes a beta request in the Anthropic Ruby SDK. Call `client.beta.messages.create`, list `"task-budgets-2026-03-13"` in `betas:`, and describe the amount as `{ type: :tokens, total: 64_000 }`. That hash is nested under `output_config:` as `task_budget`, and `max_tokens:` is still sent as its own argument.

```ruby
budget = { type: :tokens, total: 64_000 }

client.beta.messages.create(
  model: :"claude-opus-5-6",
  max_tokens: 16000,
  betas: ["task-budgets-2026-03-13"],
  output_config: { task_budget: budget },
  tools: tools,
  messages: messages
)
```